**`max_list_cost` is enforced between model requests**

`max_list_cost` is the spend cap in a Claude Managed Agents (beta) session budget, and the platform checks it before each model request, never in the middle of one. A request admitted while the session was under the cap runs to completion even if it carries the total over. The recorded `list_cost`, the session's consumption at list rates, then reads at or a fraction past the cap. A session capped at `"50"` (50 cents) can pause at `"53"`, which is expected and not a billing error.